**`renew-cert` flags and timing**

`renew-cert` is a subcommand of the setup component in the Docker Compose stack of a Claude Enterprise MCP tunnel. It renews the server certificate used by the stack's proxy, `mcp-proxy`. That certificate lasts 90 days, and renewal happens when 30 days or less remain.

```bash
docker compose run --rm -T setup renew-cert --output=dir:/data --renew-before=720h
```

Run it from the deployment directory on a daily schedule. Only an install that uses your own server certificate skips this schedule.